**An interrupted run that timed out while nobody touched it**

A developer sends `user.interrupt` to a Claude Managed Agents (beta) session, leaves it alone, and later finds that a workflow run (a background execution of the agent's multi-agent program) has ended although it had been paused. Pausing does not stop the clock on a run's lifetime, and the lifetime can run out mid-pause. The ending in that case is `timeout_error`. The client can still learn about it, because runs that finish after an interrupt emit `workflow_run.status_ended` as usual.